Binder Gauntlet's developability reference, part of Anthropic's anthropics/life-sciences repository, assesses protease exposure by counting canonical sites that fall in loop/coil, as assigned by DSSP, with relative SASA (solvent-accessible surface area) above 30%. The sites are trypsin (K/R not before P), chymotrypsin (F/W/Y/L), Asp-N (before D) and Glu-C (after E). The reference states that hyperstable helical bundles resist proteolysis in practice, so the count serves as a flag list for the lab's protease/serum assay and is not a prediction.